**`applies_to_all_workspaces = true` overrides a rule's workspace list**

`applies_to_all_workspaces`, while `true`, enables a federation rule in every workspace, whatever its `workspace_ids` list contains. Under that setting, several actions merely edit the list and leave the rule enabled everywhere: creating an `anthropic_federation_rule_workspace` (the Anthropic Terraform provider resource that normally enables a rule in one more workspace), destroying one, and enabling or disabling the rule in a workspace outside Terraform.